Binding a token to one workspace won't confine it when it calls the Claude Admin API endpoints for Workload Identity Federation service accounts, issuers and rules, because those endpoints disregard any workspace binding. Access there covers the entire organization, and only a user or service account with the admin role can be given it. What carries that access is an OAuth bearer token with the scope `org:admin`, which each request must present.